A developer at a property-management software company is building an internal timeline of what happens in the company's Claude organizations. Today admins jot notes in a shared document when they remember. The company has one organization for building on the Claude API and another where staff use claude.ai.

The Compliance API reads an organization's activity records from code, so it can feed the timeline. What it reads depends on the organization. In the Claude Console organization, it reads activity records, and a Console Admin API key can do this if the key was created after the Compliance API was turned on. In the Claude Enterprise organization, the Compliance API reads activity records and also chats and files. Where a parent organization links the two, the Compliance API is turned on once for the parent and applies to every linked organization.